Renee's team reaches Claude Code through Bedrock on AWS GovCloud. When Claude writes a long file, she would like to watch it take shape instead of waiting for the finished result.

Claude Code 2.1.346 changed Bedrock on AWS GovCloud to show long file writes as they're made. The condition is that `ANTHROPIC_BEDROCK_BASE_URL` names the GovCloud host. If her setup has that variable naming the host and she is on 2.1.346 or later, long writes appear while in progress.

A teammate who prefers not to see writes as they happen can turn the behavior off with an environment variable:

```bash
CLAUDE_CODE_ENABLE_FINE_GRAINED_TOOL_STREAMING=0
```

Setting it to `0` stops long file writes from being shown as they're made.